# What the Claude Security GitHub Action Produces

The Claude Security GitHub Action (`anthropics/claude-plugins-official/plugins/claude-security`) scans code for security vulnerabilities inside GitHub Actions. A run leaves three kinds of results: step outputs, a verdict file and a report.

**Step outputs.** There are three. `skipped` is `true` in two cases: when a run passes without reaching a verdict, and on every run that is given the input `report`. The `report` output is meant for the second job, the one that drafts and posts suggested fixes. The `receipt` output is meant for the step named `Receipt`.

**The verdict file.** The action writes `$RUNNER_TEMP/claude-security-verdict` as `key=value` lines. The key `verdict` holds `pass` or `fail`. Five more keys count the findings in that verdict: `findings`, `critical`, `high`, `medium` and `low`. With illustrative values, the file looks like this:

```
verdict=fail
findings=3
critical=0
high=1
medium=2
low=0
```

A script that reads the file should not take `findings=0`, by itself, to mean that the scan was clean.

**The report.** The report stays on the runner, in the folder `$RUNNER_TEMP/claude-security-out/reports/`. A later step may read the files there, provided it treats them as data. Nothing in any `$RUNNER_TEMP/claude-security-*` folder should be run.